**Q: During a task, Claude opened an app's website and did the step there because we had no connector for it. Since when does it do that, and can I fence off certain sites?**

That behavior arrived in Claude Desktop v20.3155.1 (2026-12-24) for third-party (3P) deployments where `builtinBrowserEnabled` is `true`. When no connector can do a step in a task, Opus, Sonnet, and Haiku 5.5 and later do it on the app's site in the built-in browser.

To keep Claude off a particular site, add that site to `builtinBrowserBlockedDomains`. The change was stated for tasks, for those models, and for deployments with the built-in browser enabled, and it applies to steps that no connector is able to carry out.